Halfway through setting up Anthropic's ip-legal plugin, from the anthropics/claude-for-legal repository, a patent attorney at a medical-device maker wonders why he is being asked which countries his company holds rights in before he has requested any actual work.

The cold-start interview, the plugin's first-run setup, explains the reason in the question itself. The jurisdiction footprint, meaning where the user holds registrations and where they enforce, feeds three skills: /clearance, which runs first-pass trademark clearance; /fto, which does freedom-to-operate (FTO) triage; and /portfolio, which works from the portfolio register. According to the interview script, "every clearance check and FTO triage needs to know which jurisdictions matter, and the portfolio register tracks renewals in each one." His answer is given once during setup and then supplies those three skills with the jurisdictions they work against.